**Q: My element chart came back with several cells marked `needs-discovery`. I'm new to this. What do I do with those before our depositions?**

Treat them as candidate deposition topics. According to the `/claim-chart` skill in Anthropic's claude-for-legal `litigation-legal` plugin, a `needs-discovery` cell often becomes a deposition topic for the `litigation-legal:deposition-prep` skill. `needs-discovery` is one of the states a cell can take in a civil element chart, shown in orange in the spreadsheet, and those rows are listed on the `_gaps` sheet with what is still needed. The link also runs back the other way: after the deposition, the new testimony fills cells in the chart. Pin cites to that testimony, such as deposition page:line references, are for the attorney to verify.